On Claude Opus 5.6 and Claude Sonnet 5.6, `schema_compilation_rate_limit_exceeded` reports that an organization has used up its share of time to compile JSON output schemas. The HTTP status that goes with this condition depends on the platform. The Claude API returns a 429, while Amazon Bedrock and Vertex AI return a 529.